`capp_` and `apc_` are the ID prefixes seen in Claude Tag credential calls (Claude Tag API, beta, Claude Enterprise organizations only). A `capp_` ID names a Bundle, and an `apc_` ID names one credential in it, returned in the `id` field of the create response. In the Python SDK, `create` and `list` take the Bundle ID positionally. `retrieve` differs: the credential ID is positional and the Bundle ID is the `bundle_id` keyword.

```python
client = anthropic.Anthropic()

credential = client.beta.organization.claude_tag.bundles.credentials.retrieve(
    "apc_01SvpyRQK3nN6eH9uhRA7n1q",
    bundle_id="capp_011CZkZjLP1cWxj5EtMmdgbq",
)
```